**`--ops wrapKey unwrapKey` and `--tags`: what each flag leaves behind**

`--ops wrapKey unwrapKey` narrows an existing Azure Key Vault key to exactly those two operations when you prepare it for Claude's customer-managed encryption keys (CMEK). Its neighbor `--tags` sets the current version's tags to whatever you list, discarding the rest. To preserve a tag, write it as `name=value` next to the organization tag:

```bash
az keyvault key set-attributes \
  --vault-name <your-vault-name> \
  --name <your-key-name> \
  --ops wrapKey unwrapKey \
  --tags anthropic-org-<ORGANIZATION_UUID>=true team=platform
```

Here `team=platform` is an example of a tag being kept.